**Naming models in `fallbacks`**

Naming models in `fallbacks` is a budgeting technique for server-side fallback, the beta feature on the Claude API and Claude Models on Google Cloud (Anthropic managed) that retries refused requests on another model. Every billed attempt uses the prices of the model that ran it, so a list of named models tells the developer ahead of time which prices can apply. The list has an upkeep cost: the developer who writes it is responsible for keeping it current.